The "Summary-First Convention" is an output rule in the `/pre-meeting` skill of Anthropic's Claude for Financial Advisors plugin. It tells Claude to open its chat reply with the Executive Summary from the prep file it has just written, using that same summary and not a second one composed for chat, and then to stop. The tables stay in the file, and Claude is not to walk the advisor through material they can read for themselves.